The `designer` agent owns stage 1, UI design, in Harness Loop by Thinh Le, a Claude marketplace plugin for AI coding agents. Its listing says to use it before any interface component is built. The work it covers is the visual system, the tokens, and named screens along with their states. The agent also renders and checks its own designs.